**Fountain's three Claude-powered capabilities**

Fountain, a frontline workforce management platform, runs an AI-native platform that Claude powers through three key capabilities, according to Anthropic's case study on the company. They are Fountain Copilot, AI Recruiter and Agent Studio. Copilot is the orchestration agent, and Agent Studio is where customers build and test their own agents.